**I've got a PNG of the page from my automation library. How do I get it back to Claude from my browser driver?**

Base64-encode it and return it from the driver's `screenshot` method as a `BetaScreenshotResult`. In the beta browser toolset of the Python and TypeScript SDKs, that method receives a `BetaBrowserScreenshotInput`, whose `tab_id` identifies the tab. The media type field is spelled differently in the two languages: `media_type` in Python and `mediaType` in TypeScript.

```python
data = self.backend.png_base64(input.tab_id)
return BetaScreenshotResult(data=data, media_type="image/png")
```

```typescript
return { data: await this.backend.pngBase64(input.tab_id), mediaType: "image/png" };
```

In both snippets `backend` stands for your own browser wrapper, which produces the base64 string. The SDK builds the `tool_result` from the returned value.